**Worked example: a Python SDK entrypoint inside a self-hosted sandbox**

A team running Claude Managed Agents (beta) gives every session its own container. Their image uses `ant beta:worker run` as its entrypoint, and now the sandbox has to serve custom tools. That requirement is one of two reasons to replace the CLI entrypoint with an SDK one. The other is non-default memory sync settings. An SDK entrypoint builds an `EnvironmentWorker` and calls `handle_item()`, named `handleItem()` in TypeScript and `HandleItem()` in Go.

Their Python starting point is this:

```python
import asyncio
import contextlib
import signal
from anthropic import AsyncAnthropic
from anthropic.lib.environments import EnvironmentWorker


async def main() -> None:
    async with AsyncAnthropic() as client:
        worker = EnvironmentWorker(client, workdir="/workspace")
        task = asyncio.create_task(worker.handle_item())
        loop = asyncio.get_running_loop()
        for signum in (signal.SIGINT, signal.SIGTERM):
            loop.add_signal_handler(signum, task.cancel)
        with contextlib.suppress(asyncio.CancelledError):
            await task


asyncio.run(main())
```

`AsyncAnthropic()` is created without a credential. Called with no arguments, `handle_item()` picks up the `ANTHROPIC_*` variables that the launcher forwarded and authenticates with `ANTHROPIC_WORK_SECRET`, the secret Anthropic issued for this session.

The handler runs as a task so that a signal can cancel it. When the container is stopped, `SIGINT` or `SIGTERM` triggers `task.cancel`, which gives the worker the chance to upload memory files that changed and remove the store directories before exiting. `contextlib.suppress` absorbs the resulting `asyncio.CancelledError`.

Before shipping, the team confirms that the image has Python SDK 1.5.0 or later, the minimum for a worker that runs on the secret alone. The matching minimums elsewhere are TypeScript SDK 0.125.0, Go SDK 1.72.0, and `ant` CLI 1.32.0 (1.33.0 when memory stores are used).